**`readOnlyHint` and `title` on `ToolAnnotations`**

`readOnlyHint` and `title` are two optional fields of `ToolAnnotations`, the Python Agent SDK class passed to `tool()` to describe a tool. `readOnlyHint` is a `bool | None` that defaults to `False`; when it is `True`, the tool does not modify its environment. `title` is a `str | None` that defaults to `None` and gives the tool a human-readable title. Clients shouldn't treat these hints as a basis for security decisions.

```python
from claude_agent_sdk import ToolAnnotations

ToolAnnotations(title="Web search", readOnlyHint=True)
```